**Q: I recall that the initiating-coverage checklist wants 8-12 risks, with numbers attached. Do I have that right, and what else counts toward depth?**

A: That is correct: 8-12 risks must be both identified and quantified. The requirement sits in the Analysis Depth group of the quality checklist for the initiating-coverage skill, in the equity-research plugin of Anthropic's anthropics/financial-services repository. Four other items share that group. An initiation report needs a comprehensive business model analysis and a detailed competitive assessment. It must analyze 3-5 years of financial trends. It must also analyze the management team, at a length of 300-400 words per executive.